# Questions and answers on the Common Room buying-committee role map

**What does the output look like?**
The account-research skill in the Common Room plugin has Claude answer a buying-committee question with a role map table, followed by Gaps and then Candidates. The table's columns are:

```
Role | Contact | Title | Engagement | Source of role
```

**Which roles can a contact receive?**
Five are available: Champion, Economic Buyer, Technical Evaluator, End User or Gatekeeper.

**How is a role assigned?**
The contact's Spark persona is used whenever one is present; Spark is one of the research sources in Common Room's data. Lacking a persona, Claude is told to work the role out from the person's title and activity and to say openly that the role is inferred.

**Do candidates come with scores or activity?**
Candidates for the gaps are drawn from Prospector, where the skill looks for companies and people outside the workspace. Prospector has no signals, scores or activity, and the skill instructs Claude not to infer any. Prospector fields are labeled as Prospector and kept apart from Common Room data.

**Can Claude save contacts without checking?**
No. The skill requires asking before every write and showing the records, the fields and values, and any segment involved. Because contacts and organizations upsert, saving someone who already exists updates that record.

**What if the user wants a new segment for the committee?**
Claude first looks for an existing segment with `commonroom_list_objects`. After writing, it reports what was saved and gives the reason for anything rejected.